An online shop's returns bot had a line in its prompt refusing returns after a fixed window. Kenji moved that check into the code that creates returns, and now he worries that the assistant will refuse customers without being able to tell them why.

Anthropic's single-agent-loop-kit anticipates this in its fold step, which turns a subagent into a skill and tools inside the main agent. A hard limit, such as a policy check, an approval rule or a "never do X unless Y" line, moves from the subagent's prompt into the tool, where it is enforced. The skill can still explain the rule, so that the agent can explain an outcome to the user.

Kenji therefore keeps the enforcement in the tool and writes a short account of the return window in the skill. The tool does the refusing, and the skill gives the agent the reason to pass on.